**Front ends are the easy bit. I believe Lovable also sets up databases and login automatically. Can you confirm, and what else is included?**

That matches what Lovable's Claude Marketplace listing claims. Under the heading "Get a production-ready backend for scale," it says four things are automatically set up for you: scalable databases, secure login, file uploads and live updates. Beyond that automatic setup, the listing says you can add AI features "in minutes," and it gives chat, image generation and text analysis as examples. Note the distinction in how the two are described: the backend pieces are set up automatically, while the AI features are something you add yourself.